An hour after launch, a school district's backend job that talks to Zoom stops working, and its maintainer searches the token response for something to renew it with. She finds nothing, and that is expected. According to the zoom-oauth skill in the partner-built Zoom plugin (anthropics/knowledge-work-plugins), Server-to-Server OAuth access tokens, which serve backend automation with no user involved, expire after 1 hour and have no separate refresh flow. The app simply requests a new token.

The response holds five fields, and a refresh token is not among them:

```json
{
  "access_token": "eyJ...",
  "token_type": "bearer",
  "expires_in": 3600,
  "scope": "user:read:user:admin",
  "api_url": "https://api.zoom.us"
}
```

The value 3600 in `expires_in` matches the one-hour lifetime. Her fix is to repeat the original `account_credentials` request to `https://zoom.us/oauth/token`.